An initiation report needs 12-20 properly formatted tables under the workflow Anthropic publishes in its anthropics/financial-services repository on GitHub: five named tables plus 7-15 more. Their numbers come from the Excel workbook `[Company]_Financial_Model_[Date].xlsx`, which Claude is instructed to open with its XLSX skill for reading spreadsheet data. These instructions make up Step 2 of Task 5, Report Assembly, in the equity-research plugin's initiating-coverage skill.